To try starting a local recording as soon as privilege is granted, the Zoom plugin's Windows Meeting SDK example hands its event listener a callback at construction time. The callback is a lambda whose only job is to call the example's start function:

```cpp
g_recordListener = new MeetingRecordingCtrlEventListener(
    []() {
        attemptToStartRecording();
    }
);
```

The listener is then registered on the recording controller, `g_recordController`. Any returned `SDKError` other than `SDKERR_SUCCESS` is logged as "Failed to set recording listener: " followed by the error. The registration call is:

```cpp
SDKError err = g_recordController->SetEvent(g_recordListener);
```